**Q: We locked our laptops with `deploymentMode`, and now a colleague can't move her Claude Desktop to our Enterprise Admin Console organization. Can we allow that for our own org only?**

Yes, with a different key. When a managed source sets `deploymentMode` to `3p` (third-party inference) or `1p` (standard Claude Desktop), a user can't move the device to an Enterprise Admin Console organization. Either value also means that Claude Desktop doesn't offer or accept the Claude API account sign-in. To permit the move only to your own organization, set `forceLoginOrgUUID` instead of restricting the device with `3p` or `1p`. The `deploymentMode` key itself is read by Claude Desktop 4.16336.0 or later.